While writing a profile of AI startups that serve finance, a trade journalist wants to state accurately which outside certifications one of them holds and which it is still working toward. For Kepler, the company founded in 2025 by Vinoo Ganesh and John McRaven that built Kepler Finance with Claude, Anthropic's April 30, 2026 article gives a split answer. Kepler had SOC 2 Type II certification at that date. ISO 27001 certification was underway, so it should not be reported as completed. The article places both alongside Kepler's audit logging, siloed customer environments and end-to-end provenance, and ties all of it to the fact that financial institutions require compliance infrastructure before they engage. The journalist should date the claim to April 30, 2026.